Financial advisors who want to build, analyze, and compare portfolios while working in Claude can add a connector that supplies Advisor Center 360° insights and analytics. With those analytics available in Claude, an advisor can ask about a client portfolio and its risk. The connector that does this appears in the Claude marketplace on claude.com under the name BlackRock Advisor Center.